A farm-equipment dealer has just run its Helm deployment so that Claude can look up spare parts on an internal MCP server. The engineer wants a quick pass-or-fail answer on whether the cluster reached Anthropic.

Two commands check the connection of a Claude Enterprise MCP tunnel on Helm:

```bash
kubectl -n mcp-tunnel get pods -l app.kubernetes.io/component=gateway
kubectl -n mcp-tunnel logs -l app.kubernetes.io/component=gateway -c tunnel-client --prefix --tail=-1 |
  grep -E "relay authenticated|at capacity"
```

A pass has three parts. Each pod shows `2/2` under `READY`. The `relay authenticated` lines, which show that Anthropic accepted the connect token, list the route names. No `at capacity` line appears.

An install with another name uses it in place of `mcp-tunnel`, and a research preview tunnel needs release 3.0.0 or later. The lines don't prove a current connection or a correct domain and certificate, so a server with a connector also needs a tool call test.